Error `skill_name_taken`, sent with status `409`, applies to plugins in the library marketplace of a Claude Enterprise organization. The Plugins API returns it from `POST /v1/organizations/plugins/{plugin_id}/versions` when the new version adds a skill named the same as an organization skill. Two fixes exist: give the skill a different name and upload again, or remove the organization skill in claude.ai.